**Worked example: choosing built-in tools for a config rename in Claude Managed Agents**

A developer wants a Claude Managed Agents session to rename a setting across a repository on the local filesystem, following a spec delivered as a PDF, and then run the tests. Each step maps to one tool in the prebuilt `agent_toolset_20260401`.

*Understand the spec.* The `read` tool opens a file from the local filesystem, and it is not limited to plain text. It also handles images, PDFs and Jupyter notebooks, so the PDF spec needs no separate tool.

*Locate candidate files.* The `glob` tool does fast file pattern matching with glob patterns, which suits a request such as listing the YAML files in the project.

*Find the old name.* The `grep` tool searches text with regex patterns. The two search tools answer different questions: `glob` matches files by pattern, and `grep` looks for matching text.

*Change existing files.* The `edit` tool performs string replacement in a file, which fits swapping the old setting name for the new one.

*Add a migration note.* The `write` tool writes a file to the local filesystem.

*Run the tests.* The `bash` tool executes bash commands in a shell session.

That accounts for six of the toolset's eight tools. The other two, `web_fetch` and `web_search`, play no part, so they stay disabled. This matches the recommended setup for Managed Agents: enable `agent_toolset_20260401` with both web tools off and `auto` as the toolset's permission policy, and switch on a web tool only for a job that requires it.